**Q: I've spent years building valuation models in private equity, and I've started using Claude for investment analysis. Is there anything from Anthropic aimed at the analytical frameworks themselves, rather than only at fetching data?**

Yes. Claude for Financial Services provides specialized Skills designed for institutional-grade analysis and frameworks. Skills for financial analysis and Skills for valuation are two examples of what it offers. These come in addition to financial data connections, which handle access to your data providers. If what you want is support for the analysis and valuation work at an institutional standard, the specialized Skills are the part of Claude for Financial Services that matches your need.